# Sorting HTTP fakes into two piles for `anthropic` Python SDK 1.x

How a test intercepts HTTP determines what it needs after an upgrade to `anthropic` Python SDK 1.x, where the SDK's HTTP layer is `httpx2` (the API-compatible fork of `httpx`).

## Pile one: fakes injected as a transport

A transport is the object a client hands each request to. Some tests build a client on a mock transport and a handler function. Such tests patch nothing, so changing the import from `httpx` to `httpx2` finishes the job:

```python
import httpx2

def handler(request: httpx2.Request) -> httpx2.Response:
    ...

http_client = httpx2.Client(transport=httpx2.MockTransport(handler))
```

## Pile two: tools that patch `httpx`

`respx`, `pytest-httpx` and `vcrpy` intercept by patching the `httpx` module. After the upgrade they load without complaint, yet they no longer see or stub what the SDK sends. The tracing tools `HTTPXClientInstrumentor` (OpenTelemetry) and Sentry's `httpx` integration go quiet in the same way. The cure is `httpx2.alias_httpx()`, which points `import httpx` at `httpx2` and has to execute before `httpx` or any of these tools is imported.

Under pytest the call must beat `respx`, `pytest-httpx` and the test modules, so it lives in an early plugin:

```python
# tests/_alias_httpx.py
import httpx2

httpx2.alias_httpx()
```

```toml
# pyproject.toml
[tool.pytest.ini_options]
addopts = "-p tests._alias_httpx"
pythonpath = ["."]
```

If `addopts` already has a value, add `-p tests._alias_httpx` to it and keep the existing options. Projects that configure pytest in `pytest.ini`, `setup.cfg` or `tox.ini` make the equivalent change in that file.

| Test style | Intercepts by | Needs |
|---|---|---|
| `MockTransport(handler)` | being the client's transport | import swap |
| `respx`, `pytest-httpx`, `vcrpy` | patching `httpx` | the alias, loaded early |